**Q: Archiving a Claude platform workspace is a POST to an `/archive` path under the workspace, correct?**

Yes. The Claude platform Workspaces API has an Archive Workspace operation, which is a POST request to the workspace's path with `/archive` appended:

```
POST /v1/organizations/workspaces/{workspace_id}/archive
```

The `{workspace_id}` placeholder is the ID of the workspace to archive. The suffix is what separates this call from Update Workspace, which also uses POST but goes to `/v1/organizations/workspaces/{workspace_id}` with nothing after the ID. Archiving therefore has its own endpoint.